The **Configure** page in Claude Tag is linked in the footer of any Claude reply in a Slack channel. It gives channel members the custom instructions field for the channel scope (the standing guidance Claude reads in that channel) with no trip through admin settings. **Configure** and admin settings write the same instructions, so a change made in one is visible in the other. Members can't edit there when the **Channel member edits** setting blocks them.